Waiting a few minutes and reloading is the first response when the Claude Console doesn't yet show that an organization has Enterprise Frontier Safeguards (EFS). Should that fail, the organization may fall under one of the cases that need another step, so those are worth checking next. The test is run in the organization carrying customer traffic, on the Programs page at platform.claude.com/settings/programs, and the thing to look for on **Enterprise Frontier Safeguards** is a button labeled **Configure**.